**My code sets `output_format` to get structured output from Claude. That's still the right parameter, isn't it?**

Not anymore. In the beta Claude Messages API, the top-level `output_format` body parameter is deprecated and will be removed in a future release. It holds a schema that specifies the format of Claude's output for structured outputs, and `output_config.format` has replaced it.

To migrate, specify the output format in the `format` field of `output_config`, the body parameter that holds configuration options for the model's output. New requests to `POST /v1/messages` should use `output_config.format` from the start, and existing code that sends `output_format` should switch before the old parameter is removed.